Tom is in his first year teaching second grade. His mentor observes him once a month, and by the time they talk he has forgotten the details of that morning. He started a reflection journal to fill the gap and abandoned it after nine days.

Claude for Teachers offers regular coaching that does not depend on his keeping a journal. It can analyze a teacher's teaching and coach the teacher on it from each day's lesson. The coaching runs on a schedule the teacher sets, so Tom chooses when it happens. In the example routine named "Every Day at Four", the schedule is every school day at four, and Claude reads the lesson from the teacher's TeachFX recording. Claude for Teachers costs nothing for verified US K-12 educators.